**Retrospective: the system prompt we mistook for a limit**

*What happened.* Our team built a tax research assistant on Claude Platform and planned to offer it to our customers (end customers) with Enterprise Frontier Safeguards (EFS). That plan required us to classify the assistant. A promptable offering takes open-ended instructions and returns open-ended output, and a non-promptable one reliably limits at least one of the two. We filed ours as non-promptable and reversed the decision in review, before launch.

*Error 1: we counted the system prompt as limiting instructions.* Users type their own questions into a text box. That makes the instructions open-ended, whether or not we add a system prompt. Instructions are limited only when users click a button, pick an option, or supply content, and we alone write what Claude is told.

*Error 2: we assumed a narrow subject was enough.* A single-field assistant, legal research being the standard example, is still promptable if people ask in their own words and read Claude's answers as written. Ours fits that description exactly.

*Error 3: nothing enforced the limit.* Our prompt told Claude to stay on tax topics, and that was all we had. A limit counts toward a non-promptable classification only when the product enforces it with guardrails. A system prompt alone isn't enough.

*What we do now.* When a classification is in doubt, we contact our Anthropic account team before going live. We describe three things: what end customers can enter, what they see, and how we enforce the limit. The offering is treated as promptable until the team replies.